**Q: My material is scattered: a report, a photo of our office whiteboard, stuff in our team chat. Do I need to retype it all before Claude can make a deck?**

You don't. Claude builds artifacts (docs, decks, designs and other work that opens beside your conversation) right in the chat, using what you provide. It can draw on:

- the conversation itself, if you talked the idea through first
- files you attach, like meeting notes, a report or a photo of a whiteboard
- your skills
- tools you have connected, like your drive, calendar or team chat

Attach the report and the photo, then ask something like: "Make a six-slide Claude Slides deck from this report for my leadership team." If your team chat is connected, name it in the request too.